A language-learning app moved from the Claude API to Amazon Bedrock and kept its old way of marking which school each request came from: an HTTP header. The developer sees no errors and assumes the marking still works.

It doesn't. The marker is a user profile ID, which attributes a request to an end customer, and Amazon Bedrock doesn't read the `anthropic-user-profile-id` header. A request with the ID only in that header isn't attributed, and an error can't be relied on to reveal it.

On Amazon Bedrock the ID belongs in the request body, in a top-level `user_profile_id` field:

```json
"user_profile_id": "uprof_011CZkZCu8hGbp5mYRQgUmz9"
```

With `Converse`, the field goes inside `additionalModelRequestFields`. The developer should also stop using the SDK client for the Claude API here, because it puts the ID in the header. The latest SDK client for `bedrock-mantle` places it in the body.